**Corporate-legal plugin: how do I work with no matter selected?**

Use `/corporate-legal:matter-workspace none`. In the corporate-legal plugin from Anthropic's claude-for-legal repository, a matter workspace holds one client's or engagement's context apart from the rest, and the `Active matter:` line in the practice-level CLAUDE.md records which workspace is in use. The `none` subcommand detaches you from all of them by setting that line to this value:

```
Active matter: none — practice-level context only
```

The skill also directs Claude to confirm the change with you. From there, you are working at practice level only.